A freelance developer, Tomás, builds an Android app for a tutoring company that holds lessons inside the app. He wants a routine that keeps library upgrades from surprising him.

The Zoom plugin for Claude, in the anthropics/knowledge-work-plugins repository, includes a Meeting SDK reference for Android that lists three compatibility practices. First, pin the exact SDK artifact version in Gradle, the Android build tool, so the build uses one known release. Second, track enum and interface additions between releases of the Zoom Meeting SDK for Android. Third, validate custom UI flows after each SDK update, because the reference rates their risk of breaking higher than that of the default UI. Tomás can turn these into a checklist: fix the version, review what was added, and retest his custom screens.